A member who was signed out keeps their seat and role and may sign in to Claude again right away, picking up a new session, a newly trusted device, or a fresh OAuth token. A Claude Enterprise organization ends those newer items by repeating the request it sent before. The repeat is safe, and when there is nothing remaining to end, the response is 200 all the same. The request in question is the Admin API's beta member sign-out, `POST /v1/organizations/users/{user_id}/sign_out`.